A property management company runs a maintenance agent and wants it to call a contractor's scheduling tools under its own name. The developer worries about what happens if the proof of identity lands with the wrong party.

In self-hosted Claude Managed Agents, available by request through an Anthropic account team, that proof is the agent identity token, a short-lived JWT that the server signs. Anyone holding it can act as the agent at its audience, meaning the receiver it was issued for, until it expires. Send tokens only to MCP servers whose operator you trust.

The settings file restricts the destinations. Each audience's `urls` are the URL prefixes of the MCP servers that can receive its token:

```yaml
agent_identity:
  issuer: https://agents.example.com
  key_file: /run/cma-server/agent-identity/signing-key.pem
  direct:
    audiences:
      - audience: https://mcp-gateway.example.com
        urls:
          - https://mcp-gateway.example.com
```

The contractor's URL belongs in such a list only once the company trusts whoever operates it.